**Q: I want a role on Claude Platform on AWS that can start agent sessions but can't change our memory stores. What do I deny, and is that airtight?**

To block every write route under `/v1/memory_stores`, deny these four IAM actions:

```text
aws-external-anthropic:CreateMemoryStore
aws-external-anthropic:UpdateMemoryStore
aws-external-anthropic:ArchiveMemoryStore
aws-external-anthropic:DeleteMemoryStore
```

That is not airtight for the role you describe. A principal with `CreateSession`, the action that authorizes `POST /v1/sessions`, can still attach a memory store to a session with `read_write` access. `read_write` is the default access for an attached store, and the session's agent can then write to it. The four denies close the direct memory store write routes, while writes made by a session's agent remain possible for a role that holds `CreateSession`.